Wage/hour, OSHA, OFCCP and EBSA press releases come from the DOL feed `https://www.dol.gov/rss/releases.xml`, and cybersecurity news comes from NIST at `https://www.nist.gov/news-events/cybersecurity/rss.xml`. Orders and notices arrive by email or RSS in the FCC Daily Digest, which is supplemented by ECFS feeds for individual dockets. ICS advisories and alerts come from CISA, where several sub-feeds are split by content type and the feed URL needs confirming on the page. All four require no authentication and are listed, as of May 2026, under US Federal — Primary in the Regulatory Source Catalog of the regulatory-legal plugin's reg-feed-watcher skill.